A veterinary clinic's scheduling agent does three kinds of work: it calls a custom tool that checks appointment slots, reads supplier stock through an MCP server, and uses the tools that the clinic's workers run. The developer is about to move the self-hosted Claude Managed Agents server to another inference provider and has budgeted a week to rebuild these integrations.

That week can go elsewhere. Custom tools, MCP tools, and the tools that your workers run are available with every provider: `anthropic`, `bedrock`, `vertex`, `foundry`, and `gateway`.

The review time is better spent on features that do depend on the provider, namely `web_search`, `web_fetch`, region pinning, model fallback, fast mode and async tools. If the new provider lacks a web tool, a custom tool or an MCP server is also the way to give the agent web access.